Ahead of a product launch, Samuel, a site reliability engineer, wants his capacity dashboard to show the usage ceilings for the whole company's Anthropic organization. He also wonders whether the same script could raise them.

The Anthropic Python SDK covers the first wish with `client.organization.rate_limits.list(**params)`. It sends GET /v1/organizations/rate_limits and returns `SyncPageCursor[OrganizationRateLimit]`.

```python
# client is the SDK client
org_limits = client.organization.rate_limits.list()
```

The second wish has no matching call on this resource, because `list` is the only method of `client.organization.rate_limits`. Workspace rate limits, which belong to a single workspace, are different: `client.organization.workspaces.rate_limits` has both `list` and an `update(rate_limit_id, *, workspace_id, **params)` method. Samuel's script can therefore read limits at both levels, while an `update` method exists only at the workspace level.